**Switching idle compaction from inside a Claude Code terminal session**

You don't have to leave a terminal session to change whether Claude Code compacts a long conversation while you're away. On v2.1.302 or later there is a menu control for it, the change takes effect immediately, and Claude Code stores it in your user settings. Run `/config` and change the row labeled **Idle compaction**.